Boilerplate HTML/React repeats every time a frontend webapp gets written, whether the request is "Build me a todo app" or something similar. A Claude skill can avoid rebuilding it by keeping a template directory, `assets/hello-world/`, that holds those boilerplate project files. The skill-creator guide in the plugin-dev plugin (anthropics/claude-plugins-official) gives this as its Step 2 example of planning an asset, and it calls the example skill `frontend-webapp-builder`.